In a subtitle-cleanup tool, the effort level was written into a config file long ago. The team has earned a move down one Claude model tier and plans to edit only the model string.

A tier drop on the Claude API needs more checking. Confirm which parameters and effort levels the target tier supports, including the `thinking` configuration the current code sends, because the target may reject it. Then reset effort to that tier's own default instead of carrying over the hardcoded level. Both the default and the supported range vary by model, so the old value may not be available or may sit at a different point in the range.

From that default, re-sweep downward against the eval, one notch at a time. If the target tier has no `effort` support, there is nothing to sweep, and the team evaluates it at its single default only.